**`401 Authentication failed` on AKS after a token-lifetime change**

An AKS (Azure Kubernetes Service) pod that federates to the Claude API through Microsoft Entra can get a `401` `authentication_error` whose message is only `Authentication failed`. One cause is an Entra `client_credentials` token that lives longer than the Anthropic federation issuer allows, which Continuous Access Evaluation (CAE) or a tenant token-lifetime policy can bring about. Decode the token and subtract `iat` from `exp`. A result over the wizard's 7,500 seconds means exchanges keep failing until the limit is increased. Edit the issuer under **Issuers** on the Claude Console's Workload identity page; the setting to raise is `max_jwt_lifetime_seconds`.